While tracking down which process was holding a port, Viktor, a systems administrator, grew tired of approving one small shell command after another in Claude Code. He wondered whether common utilities still needed his confirmation.

Many were added to the bash auto-approval allowlist, the list of shell commands that are approved automatically, over two releases. Claude Code 2.1.71 added these:

```
fmt  comm  cmp  numfmt  expr  test  printf  getconf  seq  tsort  pr
```

Claude Code 2.1.72 added six more:

```
lsof  pgrep  tput  ss  fd  fdfind
```

The 2.1.72 additions reduced permission prompts for common read-only operations. That second group covers Viktor's case, since `lsof`, `pgrep`, and `ss` are all in it. He needs 2.1.72 or later for both groups, because 2.1.71 brought only the first eleven commands.